A software engineer who solves contest problems on weekends asks a practical question: when a tool checks its own proof, what exactly does the checker get to read? In Anthropic's math-olympiad plugin for Claude Code, the answer is the clean proof and nothing of the thinking behind it. The plugin's README calls this context-isolated verification: the verifier "sees only the clean proof, never the reasoning trace". The reasoning trace is the solver's working on the way to the proof. The README's reason for hiding it is that a verifier that sees the reasoning is biased toward agreement. So when the engineer hands math-olympiad a Putnam problem, the check is made against the finished proof alone.